**Authentication in the Zoom plugin's Unreal join/start pattern**

The Unreal join/start pattern in the Meeting SDK skill of the partner-built Zoom plugin (anthropics/knowledge-work-plugins) makes authentication its second step: "Authenticate with backend-provided short-lived token/signature." The credential comes from a backend and has a short lifetime. Its place in the order is fixed by the steps around it: the SDK context of the wrapper, the layer through which Unreal code calls the Meeting SDK, is initialized first, and join/start is triggered afterwards.